**A user asks a question while my long, asynchronous Claude Fable 5 agent is mid-loop. Must the agent end its turn to reply?**

No. Give it a client-side send-to-user tool, which delivers messages verbatim while the turn continues:

```json
{
  "name": "send_to_user",
  "description": "Display a message directly to the user. Use this for progress updates, partial results, or content the user must see exactly as written before the task finishes.",
  "input_schema": {
    "type": "object",
    "properties": {
      "message": {
        "type": "string",
        "description": "The content to display to the user."
      }
    },
    "required": ["message"]
  }
}
```

When the model calls it, render the input in your UI and return a simple acknowledgement as the tool result. Tool inputs are never summarized. Claude Fable 5 rarely calls the tool without a system prompt instruction, so add one, and limit the tool to user-facing content, excluding narration and reasoning.